A contractor joins a solar installer's organization in the Claude Console to build a tool that has Claude explain quotes to homeowners. On the API keys page, the button she was told to click is grayed out. Reloading and switching browsers change nothing.

A missing or disabled **Create key** button has two possible explanations. Her role might not allow her to create a Developer API key, the secret that lets code call the Claude API. Alternatively, an organization admin might have turned off key creation.

To learn which case applies and what to do about it, she checks "Who can create which key" on the Developer API keys page of the Claude Platform docs. It covers which roles can create keys. Once key creation is open to her, she returns to `platform.claude.com/keys/api-keys` and clicks **Create key**.